An architecture firm wants an inventory of what staff uploaded into claude.ai: drawings, spreadsheets, pasted notes. Its developer counts every attachment on every message as an upload, then finds a few attached to Claude's replies that no employee provided.

In the Compliance API, open to Claude Enterprise organizations, the Get chat messages endpoint gives each message a `files` array. It holds the files and text attachments the user attached, as claude.ai stored them, for example PDFs, images, spreadsheets, documents and pasted text. These typically sit on user messages.

There is one more case. A chat can continue in a session in the cloud, and on an assistant message `files` can include files that Claude gave the user from that session. To inventory uploads, read `files` on messages whose `role` is `user`, and record entries on `assistant` messages separately. The array can be `null`.